A freelance web designer needs a client's footer links rearranged. It is a small one-off job, and she wonders whether she must set up any automation in Claude Code before asking.

She doesn't. In the Claude Code team's taxonomy of loops (agents repeating cycles of work until a stop condition is met), this is a turn-based loop. A user prompt triggers it, and it stops when Claude judges that it has completed the task or needs additional context. The team says it is best for shorter tasks that are not part of a regular process or schedule.

To keep usage down, she should reduce the number of turns. The team names two ways: write specific prompts, and improve verification with skills, which encode her manual checking steps so Claude can check more of its own work.